**In what order should a Flask endpoint for Managed Agents webhooks do things? I was going to look at the event type first.**

Verify before you read anything. The order is verify, dedupe on `event.id`, dispatch on `data.type`, then acknowledge with 204. With the Python SDK:

```python
import anthropic
from flask import Flask, request

client = anthropic.Anthropic()  # reads ANTHROPIC_WEBHOOK_SIGNING_KEY from env
app = Flask(__name__)


@app.route("/webhook", methods=["POST"])
def webhook():
    try:
        event = client.beta.webhooks.unwrap(
            request.get_data(as_text=True),
            headers=dict(request.headers),
        )
    except Exception:
        return "invalid signature", 400

    if event.id in seen_event_ids:
        return "", 204
    seen_event_ids.add(event.id)

    data = event.data
    match data.type:
        case "session.status_idled":
            session = client.beta.sessions.retrieve(data.session_id)
            notify_user(session)

    return "", 204
```

An exception from `unwrap()` produces a 400 response and stops the request there. `seen_event_ids` and `notify_user` stand for your own store of processed event IDs and your own notification function.